# Worked example: an MCP OAuth vault credential that refreshes (Claude API, beta)

A Managed Agents project connects to an OAuth-protected MCP server whose access tokens expire. The goal is a credential that the API can renew. The request goes to `POST /v1/vaults/{vault_id}/credentials`, with the target vault's identifier in place of `vault_id`. The `anthropic-version`, `anthropic-beta` and `anthropic-workspace-id` headers are optional.

```json
{
  "auth": {
    "type": "mcp_oauth",
    "access_token": "example-access-token",
    "mcp_server_url": "https://mcp.example.com/mcp",
    "expires_at": "2030-01-01T00:00:00Z",
    "refresh": {
      "client_id": "example-client",
      "refresh_token": "example-refresh-token",
      "token_endpoint": "https://auth.example.com/token",
      "token_endpoint_auth": {
        "type": "client_secret_basic",
        "client_secret": "example-client-secret"
      },
      "scope": "read write"
    }
  }
}
```

**Required pair.** The `access_token` is what the MCP server receives (1–8192 characters, no control characters), and `mcp_server_url` identifies that server (1–2047 characters).

**Expiry.** The optional `expires_at` records when the access token expires. It is an RFC 3339 date-time and has to lie in the future.

**Refresh.** The optional `refresh` object lets the API obtain a new access token once the current one expires. Four fields are required inside it: `client_id` (up to 1024 characters), `refresh_token` (up to 8192), `token_endpoint` (up to 2047) and `token_endpoint_auth`. The `client_id` can't be changed after creation.

**Client authentication.** Here `"client_secret_basic"` sends the secret to `token_endpoint` with HTTP Basic authentication. The alternatives are `"client_secret_post"`, which puts the secret in the POST body, and `"none"`, for an endpoint that needs no client authentication. Both secret-based types require a `client_secret` of 1–512 characters.

**Extras.** This example sets `scope`, the OAuth scope for the refresh request (up to 8192 characters), and omits `resource`, the OAuth resource indicator (up to 2047). Both are optional.